"Do I have to slice the old turns out myself?" asks the developer of a genealogy research assistant, whose agent starts slow archive lookups as async tools. He has drafted a pruning function and distrusts it.

He can skip it. When the Messages API receives a `compaction` block, the summary produced by threshold compaction (edit `compact_20260112`, beta header `compact-2026-01-12`), it ignores all content blocks before that block. A client may therefore leave the original messages in its list, append each response's content, and let the API remove the compacted part.

For this product the choice matters. With async tools, a tool call can still be running at the `compaction` block, so keeping the full list is the only approach that is always safe. Dropping messages by hand is the other option, and it lacks that guarantee.